**The `VideoSession` React component**

`VideoSession` is the React component in the session join pattern of the Zoom plugin (anthropics/knowledge-work-plugins). It joins a Zoom Video SDK session and takes three props: `topic`, `signature` and `userName`. Its work is divided among four `useEffect` hooks, which initialize the SDK, join the session, set up event listeners, and start the user's own video. The SDK names it uses are imported from `@zoom/videosdk`.

```typescript
import ZoomVideo, { VideoClient, Stream, VideoQuality } from '@zoom/videosdk';

interface Props {
  topic: string;
  signature: string;
  userName: string;
}
```